A board member with no technical background keeps hearing that patching on the usual schedule is too slow now, and she asks the company's security lead why. The security lead borrows the argument made in the Kai case study on claude.com, which describes Kai, a cybersecurity startup that builds autonomous defense on Claude.

That case study says AI has made attackers fast. The window between a vulnerability's discovery and its exploitation has shrunk from weeks to hours, and sometimes to minutes. Defenders, meanwhile, face more findings than any human team can investigate, and AI-enabled attackers move faster than people can resolve the backlog. The result is an exploitable time gap, which the case study calls structurally impossible to close with human-led workflows alone.